A Team or Enterprise plan member may open Settings > Cowork in Claude Desktop and find that "Preferred browser" lacks an option, or may not see a side-panel browser in Claude Cowork at all. The person to reach in either situation is the organization's admin. On these plans, availability is set by the organization's owner, whose control extends to both of Cowork's browsing methods: Claude in Chrome, the extension for the user's own Chrome, and the built-in browser.